A research nurse at a university hospital has drafted most of a protocol for an NIH-funded drug trial and wants to know what belongs at the very end of the document.

The clinical-trial-protocol skill in Anthropic's GitHub repository anthropics/healthcare includes an asset, `FDA-Clinical-Protocol-Template.md`, that shows her. It is a suggested format for Phase 2 and 3 trials funded by the National Institutes of Health (NIH) and run under an FDA Investigational New Drug (IND) or Investigational Device Exemption (IDE) application. Its closing parts, in order, include 10.1.12 Conflict of Interest Policy, 10.2 Additional Considerations, 10.3 Abbreviations, 10.4 Protocol Amendment History and 11 References.

The template says to incorporate all sections in the same order. If one does not apply to her trial, she still includes it and indicates that it is not applicable.